**Q: I maintain an MCP server, and someone running it in Claude Code sent me this. My schema is valid JSON Schema, so what's the complaint?**

```text
API Error: 400 ... tools.N.custom.input_schema.properties: Property keys should match pattern '^[a-zA-Z0-9_.-]{1,64}$'
```

Validity is only one of the requirements. The Claude API also enforces a naming rule on the top-level property names in a tool's `input_schema`, and one of yours breaks it, so the API rejected the whole request.

Each top-level property name must be 1 to 64 characters long and contain only ASCII letters, digits, `_`, `.` and `-`. A name with a space, an accented letter or more than 64 characters fails the pattern. Rename the offending properties in the tool's `input_schema` on your server, and keep the schema valid JSON Schema.